Netlify Skills, a Claude Code plugin, has skill references for a wide set of Netlify features. Its marketplace listing names serverless functions, edge functions, Blobs object storage, managed Postgres (called Netlify DB), Image CDN, forms, caching, configuration, CLI and deployment, framework adapters, and AI Gateway. Claude draws on whichever of these references is relevant to the Netlify feature that a user asks about.